In Claude Managed Agents, the vault feature holds the credentials that Model Context Protocol (MCP) servers require for authentication. MCP servers give agents tools for working in other systems. When one of them uses OAuth, its tokens go into a vault credential of type `mcp_oauth`. A self-hosted Claude Managed Agents server refuses that credential unless it has an encryption key or a secret manager. The Kubernetes and Docker Compose installs set the encryption key.